To change a Zoom mailbox's vacation response setting, grant or revoke a delegate's access, or create or delete an email filter, an app relies on the same permissions it uses to write emails. Label management belongs there too, with separate APIs to create, update, patch and delete a label. The Zoom plugin's classic OAuth scope reference in anthropics/knowledge-work-plugins places all of these calls under both `mail:write` and `mail:write:admin`.